**Q: I archived an agent on Bedrock yesterday and now it's missing from the list call. I thought listing returned everything. Is it gone?**

Listing doesn't return everything by default. The List Agents endpoint for Claude Managed Agents on Amazon Bedrock (beta) leaves archived agents out unless you ask for them. The optional boolean query parameter `include_archived` controls this, and it defaults to false. Set it to true and archived agents are included in the results:

```
GET /anthropic/v1/agents?include_archived=true
```

To tell the two kinds apart in that response, check each item's `archived_at` field: it holds a date-time for an archived agent and is null for one that isn't archived.